**Starting a web task from the train**

On her morning commute, a purchasing manager remembers that she needs prices from four furniture vendors before a meeting. She has only her phone; her computer is at home.

Claude can browse for a task started from web or mobile, provided her preferred browser is ready. Her **Preferred browser** setting is the built-in browser, the one that comes with Claude Desktop and opens beside the conversation. For that browser, being ready means Claude Desktop needs to be open and online on her computer. If she left the app running with a working connection, she can describe the task from her phone. If she quit the app or the computer is offline, the requirement isn't met.

The built-in browser works with Claude Desktop for macOS, Windows, and Linux (beta) on Pro, Max, Ultra, Team, and Enterprise plans, unless an organization's owner has turned it off.